**Which MCP tunnel container can write to `/data`**

Two containers in the Docker Compose deployment of Claude Platform MCP tunnels (research preview, programmatic access) see the host's `./data` folder at `/data`, with different permissions. The one allowed to write is `setup`, whose mount has no `:ro` suffix. The one limited to reading is `mcp-proxy`, which also gets its config file read-only at `/etc/mcp-gateway/config.yaml`.

```yaml
  setup:
    volumes:
      - ./data:/data
  mcp-proxy:
    volumes:
      - ./config/mcp-proxy.yaml:/etc/mcp-gateway/config.yaml:ro
      - ./data:/data:ro
```